**Q: Approved via vendor link. Is "finish setup" one checklist for everybody?**

There are two paths, and you follow the one that matches what you need.

The **data retention exemption** lets Covered Models (the models that require data retention) run under the vendor's Legacy zero data retention (Legacy ZDR). You accept no terms for it. You tell the vendor that you're approved, and it takes effect when the vendor moves your requests. It applies only if the vendor has Legacy ZDR and has completed its own steps with Anthropic.

**Enterprise Frontier Safeguards (EFS)**, which is in beta, asks more of you: in Anthropic's Verification Portal you confirm the program requirements and accept the terms, an acceptance you can't undo yourself. The vendor then connects your bucket and key and turns EFS on.